**App tools in the Retool plugin for Claude**

The Retool plugin for Claude includes three tools for apps among those shown on its Claude marketplace page:

```
retool_generate_react_app
retool_list_apps
retool_get_app
```

Their verbs are generate, list and get. `retool_generate_react_app` is the only tool in the plugin's list of 23 whose name mentions React, and the only one whose name uses the verb generate.